**Counting `text_stream` chunks to estimate output tokens: close enough?**

*I increment a counter on every chunk from Claude in my Python script and log that as tokens.*

There's no need to estimate, and a delta can be a token or a chunk, so the count isn't a token figure. The Claude API Python SDK assembles usage into the final message. Once the loop ends, call `stream.get_final_message()` and read `usage.output_tokens` from the result.

```python
with client.messages.stream(
    model="claude-opus-5-6",
    max_tokens=64000,
    messages=[{"role": "user", "content": "Write a story"}]
) as stream:
    for text in stream.text_stream:
        print(text, end="", flush=True)

    final_message = stream.get_final_message()
    print(f"Tokens used: {final_message.usage.output_tokens}")
```

Remove the counter and log `final_message.usage.output_tokens` in its place.